The team behind a freight-quoting tool learns that the Claude model it uses is no longer recommended. Quotes still come back, so the lead developer proposes leaving everything alone until the final week.

That model is in the state Anthropic calls Deprecated: it still functions and has a recommended replacement, but it is on its way to retirement. Continuing to function is different from being fully supported. Anthropic warns that deprecated Claude models are likely to be less reliable than active ones, where Active means fully supported and recommended for use.

For a quoting tool that customers depend on, the fitting move is to shift the workload to an active model now. Anthropic's guidance is that moving workloads to active models is how an application keeps the highest level of support and reliability, even while the deprecated model still answers.